# The MCP discovery cache in Claude Code

Claude Code can keep a discovery cache for MCP (Model Context Protocol) servers. With the cache on, a remote HTTP or SSE server that you have used before can show the `cached` status, which requires Claude Code v2.1.221 or later. The environment variable `MCP_DISCOVERY_CACHE` is the switch: `1` turns the cache on and `0` keeps it off. When the variable is unset, the cache is off unless a gradual rollout has enabled it for your account.

At each start, the age of a cache entry decides what happens to it.

1. **Within `MCP_DISCOVERY_CACHE_TTL_S` (default 900 seconds).** Claude Code uses the entry without refreshing it.
2. **Older than the TTL, within the maximum age.** Claude Code still uses the entry and refreshes it in the background.
3. **Older than `MCP_DISCOVERY_CACHE_MAX_STALE_S` (default 14400 seconds, or 4 hours).** Claude Code discards the entry and connects the server at startup, as it does with the cache off.

The maximum age is capped at 7 days. Versions before v2.1.238 used a default of 86400 seconds (24 hours) and applied no cap.

An entry can also be lost through failed refreshes. `MCP_DISCOVERY_CACHE_STRIKES` counts how many background refreshes in a row may fail before Claude Code discards the entry and connects the server at the next start. Its default is 1, and it requires v2.1.238 or later. On a network that drops occasionally, a higher value stops a single failed refresh from discarding the entry.

```bash
export MCP_DISCOVERY_CACHE=1
export MCP_DISCOVERY_CACHE_MAX_STALE_S=28800
export MCP_DISCOVERY_CACHE_STRIKES=3
claude
```

This session turns the cache on, accepts entries up to 8 hours old, and sets the limit at three consecutive failed refreshes.